**Someone told me our cost-tuning agent for a Claude app needs "falsifiers". What are those, and what goes with them?**

A falsifier is a named outcome, written down before the round runs, that would show a lever (the change being tried) is dead: "if X happens, the lever is dead; say so." It belongs to a rule of Claude cost-reduction searches that the optimizer predicts before it measures.

Each round's proposal has to include, for every cell (each configuration being run):

- a point estimate and an 80% interval for score
- a point estimate and an 80% interval for cost

The named falsifiers accompany those forecasts. Predicting only one of score or cost does not meet the requirement. After the round, the outcomes are compared with the intervals.